On a Friday afternoon, a research nurse realizes that a participant was enrolled without meeting the entry criteria. Whom does she tell, and how fast? The deviation-reporting guidance in the clinical-trial-protocol skill from Anthropic's life-sciences repository answers this. Every protocol deviation, meaning any departure from the protocol, is reported to the sponsor. Major deviations, such as enrolling an ineligible participant, go to the sponsor immediately, within 24 hours. Minor ones travel through routine reporting, along with data transmission. Major deviations are also reported to the Institutional Review Board (IRB) according to that IRB's requirements, typically within 5-10 days. For documentation, the site maintains a deviation log. Following this guidance, she notifies the sponsor within 24 hours, reports to the IRB on its timeline, and enters the event in the site's log.